Among its tools, the Ontora connector for Claude has eight that concern results, reports and transcripts from employee interviews. For results, it lists `query_campaign`, `aggregate_facts` and `get_question_results`. The report tools are `get_report_outline`, `get_report_section` and `export_report_markdown`, and transcripts are covered by `get_transcript_page` and `export_transcript_markdown`.